Reviewing telemetry for unattended nightly jobs, Noor sees extra Claude Code requests whose API request events have `query_source` set to `agent_summary`. They produce short lines like "Running auth module tests", which nobody reads overnight.

Those requests write progress summaries for subagents. Setting `CLAUDE_CODE_DISABLE_AGENT_PROGRESS_SUMMARIES` to `1` stops them, and the subagents carry on working as before. The variable requires Claude Code v2.1.318 or later.

```bash
export CLAUDE_CODE_DISABLE_AGENT_PROGRESS_SUMMARIES="1"
```

Noor should check whether any Agent SDK app shares that environment. The variable overrides `agentProgressSummaries`, so an app that passes `true` still receives subagents' `task_progress` events, but without the `summary` field. A dashboard that displays that field would have nothing to show.